**When the Zoom RTMS example bot stops trying to reconnect**

Reconnecting does not go on indefinitely in the Zoom plugin's example bot for Real-Time Media Streams (RTMS), published in Anthropic's knowledge-work-plugins repository. The bot counts attempts in `reconnectionAttempt`, and when the count goes above `config.reconnect_max_attempts` it gives up and shuts the signaling and media WebSockets. The method of `ResilientRTMSConnection` that closes the two sockets is `cleanup()`.

```javascript
cleanup() {
    if (this.signalingWs) this.signalingWs.close();
    if (this.mediaWs) this.mediaWs.close();
}
```